"If Anthropic keeps nothing, then nothing gets flagged anymore, right?" A developer of an interactive-fiction engine says this while moving the product to zero retention on Claude's most capable models.

Under Enterprise Frontier Safeguards (EFS), the beta Zero Data Retention offering for eligible organizations, flagging continues. Anthropic still runs automated safety monitoring, and the flagged cases it finds are called Safety Cases.

What EFS changes is who reads them. Anthropic Human Review is always off with EFS, so people at the fiction company review Safety Cases, and reviewers at Anthropic do not. The developer should plan for colleagues to handle those cases. The no-retention arrangement without any automated safety monitoring is Legacy ZDR, which has limited model and capability access.